House Blueprints for Minecraft is a plugin listed in the Claude marketplace on claude.com. A user tells Claude what they want to build in Minecraft, with a cottage, a castle and a lighthouse given as examples, and receives a plan to build it from. The plugin's listing carries a disclaimer: "NOT AN OFFICIAL MINECRAFT PRODUCT. NOT APPROVED BY OR ASSOCIATED WITH MOJANG OR MICROSOFT."